**Desktop control with a Haiku model on Amazon Bedrock versus Google Cloud**

A developer who moves a computer use integration to Claude Haiku 5.5 and leaves `computer_20250124` in the request will get a 400 error. The replacement Anthropic named at the October 7, 2026 launch was not the same everywhere. On Google Cloud, and on the Claude API, the integration had to switch to the `computer_toolset_20260801` toolset. A deployment on Amazon Bedrock took a different version instead, `computer_20251124`.